**Q: Am I right that `orchestrate_reprice.py` in the TRES swap repricing skill produces both a plan file and a separate file of mutation variables?**

Correct. In the tres-asc845-swap-reprice-skill of the TRES Finance plugin for Claude Code, `orchestrate_reprice.py` prints a preview to stdout and writes two files. The first, `reprice_plan.json`, is the full plan with per-transaction adjustments. The second, `reprice_mutations.json`, holds ready-to-execute variables for the `setManualFiatValue` mutation, which the skill runs only after the user confirms.

A second script, `reprice_swaps.py`, contains the canonical implementation of the repricing logic. It can be run directly when only lower-level repricing is wanted, without orchestration, and its flags are found in `scripts/reprice_swaps.py`.